**When no human is at the browser: MCP's authorization gap**

Pasted API keys and long-lived refresh tokens are what existing Model Context Protocol (MCP) servers tend to rely on, while MCP authorization expects a human in a browser to give consent. More and more callers don't match that picture. Some are cloud workloads carrying their own identity, some work on behalf of an absent user, and some launch sub-agents whose authority should be narrower than the parent's. The roadmap of 2026-11-16 addresses this under Agent Identity and Enterprise-Ready Security, aiming, without a firm commitment, at a standard server-side treatment of agent identities built on standards that already exist.